# Four misconceptions about Claude's preserved-thinking checks

Claude's API applies two tests to a replayed `thinking` block: a model check, on whether the current model reads the producing model's blocks, and a prefix check, on whether the preceding conversation is unchanged. The field `prefix_mismatch_behavior` selects how a prefix mismatch is handled.

**"Every mismatch entry is a bug in our code."** Only `prefix_binding_mismatch` is a harness finding. `model_binding_mismatch` reports the other check.

**"Entries after a model switch signal a costly fault."** `model_binding_mismatch` entries are expected after a switch and are unbilled. The request's `model` field is not part of the conversation record, so a switch alone never fails the prefix check.

**"An unset field gives the same outcome everywhere."** Claude Opus 5.6, Claude Sonnet 5.6, Claude Fable 5.2, Claude Mythos 5.2 and Claude Mythos 5.1 are the exceptions to the uncertainty. On other models, a request with the field unset might or might not get the 400. Bedrock and Vertex add a date for those other models:

| First use of Claude on Bedrock or Vertex | The 400 with the field unset |
|---|---|
| On or after August 31, 2026 | Applies |
| Earlier | Might or might not occur |

**"It passed today, so the harness is safe."** One result says nothing about later requests, and that includes requests moved to a new organization or cloud account. A harness can edit history unnoticed for a while and then begin returning 400s. The remedies are to fix the edits or to set `prefix_mismatch_behavior` explicitly.